Deepa maintains her engineering team's release instructions for Claude, and the main file has grown to 470 lines. One supporting document beside it runs to 400 lines. She wants to know whether to keep adding.

The skill-creator skill, part of Anthropic's claude-plugins-official repository, advises keeping SKILL.md, a skill's main instruction file, under 500 lines. When the file approaches that limit, the advice is to add another layer of hierarchy, with clear pointers about where the model using the skill should go next to follow up.

Two related patterns apply to her supporting documents. SKILL.md should reference files clearly and give guidance on when to read them. Large reference files, those over 300 lines, should include a table of contents. Deepa would move detail out of her main file, add pointers saying when to open each new file, and give the 400-line document a table of contents.